**Q: Where's the official price list for Claude on Amazon Bedrock? Can I just use Anthropic's per-token table?**

Check the AWS page at aws.amazon.com/bedrock/pricing/. Amazon Bedrock is a partner-operated cloud platform, meaning the cloud provider invoices you and publishes the official prices. Claude Models on Google Cloud (Google managed) works the same way, with official prices at cloud.google.com/vertex-ai/generative-ai/pricing#claude-models.

Similar names hide a different arrangement. Claude Platform on AWS and Claude in Microsoft Foundry are Anthropic-operated cloud platforms, and their charges reach you through a marketplace: AWS Marketplace and the Azure Marketplace respectively. Before looking up a price, confirm which product you use, because Amazon Bedrock and Claude Platform on AWS fall into different billing categories even though both involve AWS.